Two developers share a small analytics repository whose enforced policy asks for two people. Noor opens a pull request, Felix approves it, and the requirement is met. Noor expected to need a third colleague.

Claude Approvals can count the author. If a person with write access opened the pull request, the author can count as a required approver without approving, in a `seats` set that includes them. The author can even meet `seats: 1` alone, except on a fork's or an outside contributor's pull request.

Who counts follows the commits. At the commit the pull request was opened with, it is the person who opened it. After a later push, it is the person who both wrote and pushed the latest commit. A team that wants only other people to count can exclude the known authors:

```yaml
seats: [{ count: 1, from: [humans, "!pr/authors"] }]
```